An agent reading a trial card in the Clinical Trial Forecast skill finds the trial's NCT id, acronym, asset with mechanism, and sponsor at the top. After that come phase and status, N, the design (comparator and background therapy), the population, and the primary endpoint at its timepoint. Next are headline results per arm or the expected readout, whether the primary endpoint was met, sites and countries, data-quality and estimand notes, and why the trial matters for the report goal. The `trial_checklist_condense` prompt defines this field list for `card_markdown`.